A workspace ID on Claude Platform, which carries the `wrkspc_` prefix, can be looked up in two places. The Workspaces page of the Claude Console (`platform.claude.com/settings/workspaces`) shows it in the **ID** column, and that page includes the default workspace. List Workspaces in the Admin API also returns IDs, but it leaves the default workspace out unless you pass `include_default=true`.